Working alone on an individual account, a hobbyist built a bird-sighting journal that calls the Claude API to tidy field notes. He reads about teams pulling exact spending reports and goes looking for the credential to do the same.

He won't find one. The Usage and Cost Analytics API, which serves `GET /v1/organizations/analytics/usage` and `GET /v1/organizations/analytics/cost`, has no credential for individual accounts. Organizations do get access, though which credential they need depends on the organization type and the platform.

His route is to estimate the cost profile from his own request-building code instead of measuring it. That means reading how large the system prompt and tool schemas are, how many turns a conversation runs, how long the responses are, and which model and effort level the requests use.